# Worked Example: Comparing Four Versions in an MCP Registry Aggregator

Suppose one MCP server was published to the MCP Registry (currently in preview) four times, with these `version` values from `server.json`, in order of publication:

| Order | Version | Valid semantic version? |
| - | - | - |
| 1 | `1.2.3` | yes |
| 2 | `1.2.3-1` | yes (prerelease) |
| 3 | `2025-06-18` | no |
| 4 | `2025.06.18` | no |

Assume that only the fourth carries the "latest" mark; the registry always gives that mark to a newly published version it cannot parse as semantic. An MCP Registry aggregator following the recommended (SHOULD-level) comparison rules handles the pairs as follows.

**`1.2.3` against `1.2.3-1`.** Neither is marked "latest" and both are valid semantic versions, so semantic versioning comparison rules apply. A prerelease such as `1.2.3-1` sorts before its regular version, which makes `1.2.3` later even though it was published first.

**`1.2.3` against `2025-06-18`.** Only one side is a valid semantic version. The aggregator should treat the semantic one, `1.2.3`, as later, despite the more recent publication of the date-style version.

**`1.2.3` against `2025.06.18`.** This pair is also mixed, but `2025.06.18` is marked "latest". The rule that a version marked "latest" is treated as later comes first in the list, ahead of the rule favoring semantic versions, so taking the rules in their listed order makes `2025.06.18` later.

**`2025-06-18` against `2025.06.18`.** The "latest" mark on `2025.06.18` makes it later. Had neither version carried the mark, the aggregator would face two strings that are not valid semantic versions, and it should then compare their published timestamps. That comparison gives the same answer here, because `2025.06.18` was published last.